If Claude can't use a freshly connected OAuth 2.0 authorization server in any Slack channel, check how the connection was bundled. In Claude Tag, a connection reaches only the channels its bundle covers, and channels with guests and Slack Connect channels have their own limits on top of that. When the admin made a new bundle during the connect dialog, it covers no places yet, and someone has to choose where it applies. The setting that controls this reach is the connection's access bundle, picked from the **Access bundle** list.